An HR specialist, Leila, has been pasting long stretches of the staff handbook into her agent's instructions so that it can quote company policy. The instructions have become unwieldy. In the Python breakouts of the Agent SDK workshop (anthropics/agent-sdk-workshop), the pre-built `knowledge` tool category addresses this need, since it is useful for any agent that cites internal docs.

A tool category is a named group of tools, enabled in the breakout's `config.py`:

```python
TOOL_CATEGORIES = ["knowledge"]
```

That line gives the agent two tools, `search_knowledge_base` and `read_document`. The category reads from two files, `knowledge_base.json` and `documents.json`, and that is the material Leila's agent can search, read and cite. Their full tool names are `mcp__knowledge__search_knowledge_base` and `mcp__knowledge__read_document`.